Dr. Gary Walker, Chief of the Division of Radiation Oncology at Banner MD Anderson Cancer Center, described the record volume in oncology referrals at Banner Health: "On extreme examples, you get a referral from perhaps another clinic where they could have 100, 200, 300 pages of documents that we have to go through." For complex referrals, Banner's oncologists had to review lab results, imaging reports, treatment histories and consultation notes to create a history of present illness.